**My Kubernetes probe and my monitoring can't reach the health endpoint on the Claude Code self-hosted Agent Proxy. What am I missing?**

Check the address of the health listener. Probes and monitoring can't reach `127.0.0.1` inside the pod, so set the `SELF_HOSTED_AGENT_PROXY_HEALTH_ADDR` environment variable to `:8081` on the proxy's container:

```yaml
env:
  - name: SELF_HOSTED_AGENT_PROXY_HEALTH_ADDR
    value: ":8081"
```

A readiness probe can then call `/readyz` on port 8081. Once the health listener is reachable, restrict who can use it: open it only to your monitoring, probes and load balancer health checks, and enforce that with a NetworkPolicy that your network plugin applies over IPv4 and IPv6. It is separate from the listener that runners use, which the example pod runs on `:8443`.